Midway through returning to an older release, a developer at a tea subscription service finds that the names in her usual commands don't match what the old stack calls things. Her customer-reply agent runs on self-hosted Claude Managed Agents under Docker Compose, and she is rolling back to 0.15.0.

A rollback uses the old release's names, and two of them changed at different releases:

| Current name | Earlier name | Used in |
| --- | --- | --- |
| `cma-server` Compose service | `cma-onprem` | 0.15.0 or earlier |
| `cma-server-admin` command | `cma-onprem-admin` | 0.14.0 or earlier |

For her target, 0.15.0, only the first row applies: she types `cma-onprem` for the service and keeps `cma-server-admin` for the command. A rollback to 0.14.0 or earlier would need both earlier names, `cma-onprem` and `cma-onprem-admin`.